Extension repositories are the unit that SEP-2133 (created 2025-01-21, status Final) chose for organizing Model Context Protocol (MCP) extensions, the optional additions that define capabilities beyond the core protocol. The proposal preferred them to individual, independent extensions. A repository supplies a natural group and a governance structure, and its maintainers can enforce structure and conformity on the extensions it holds. Because SEP-2133 records the design as it was accepted, later changes appear in the current MCP specification and its changelog.